**One named failure that arrives as a 503**

Kwame supports an e-commerce team's tooling. His upload script for revised skill files looks for a named error only when the HTTP status is 400; anything in the 500 range is written to the log as "server problem" with no further detail. One afternoon a 503 shows up and the log offers no clue.

The script can miss a specific code this way. The Claude API's beta Create Skill Version method (`POST /v1/skills/{skill_id}/versions`) can return `cmek_context_unavailable` with HTTP status 503. It is the only one of the method's six listed codes with that status; the other five, including `cmek_key_disabled` and `cmek_key_network_blocked`, use 400.

Kwame updates the handler to read `error.details.error_code` from the response body on 503 responses too. It should still cope with the general HTTP errors, which any Claude API method can return.